Kwame administers an Anthropic organization for a consulting agency. He tries to remove a retired key configuration and gets back HTTP status 400, with `external_key_in_workspace_policy` in the response body.

That code comes from the Claude API's Delete External Key endpoint, `DELETE /v1/organizations/external_keys/{external_key_id}`, and it appears as the value of `error.details.error_code`. It means the organization's Workspace Policy lists this External Key as an allowed key. While the policy lists it that way, the External Key can't be deleted, and it can't be reconfigured either.

The block lasts as long as the listing does, so Kwame's deletion has to wait until the Workspace Policy no longer names the key as allowed. Separately, the endpoint rejects the request if any workspace still references the config.